Each Anthropic SDK client for Claude Models on Google Cloud (Anthropic managed) has a counterpart for Claude Models on Google Cloud (Google managed). `AnthropicGoogleCloud` pairs with `AnthropicVertex`, and C#, Ruby and PHP have their own forms of the names:

```text
        Anthropic managed              Google managed
C#      AnthropicGoogleCloudClient     AnthropicVertexClient
Ruby    Anthropic::GoogleCloudClient   Anthropic::VertexClient
PHP     Anthropic\GoogleCloud\Client   Anthropic\Vertex\Client
```